Marta runs a small translation bureau and wrote a Claude Code slash command meant to call a script shipped in her team's plugin. When she runs it, the placeholder for the plugin's folder stays as literal text instead of becoming a real path.

The placeholder is `${CLAUDE_PLUGIN_ROOT}`, an environment variable available in plugin commands that resolves to the absolute path of the plugin directory. The plugin-features reference of the command-development skill in Anthropic's plugin-dev plugin (GitHub repository anthropics/claude-plugins-official) lists three checks for when it does not expand. Marta should make sure the command is loaded from a plugin, check that bash execution is allowed, and verify that the syntax is exactly `${CLAUDE_PLUGIN_ROOT}`. A working command looks like this:

```markdown
---
description: Run custom linter from plugin
allowed-tools: Bash(node:*)
---

Lint results: !`node ${CLAUDE_PLUGIN_ROOT}/bin/lint.js $1`
```